Xmemo is the name of the connector included in the XMemo plugin for Claude, and it connects to xmemo.dev. The connector's name is written with a lowercase "m", unlike the plugin's name, XMemo. The plugin, which its Claude marketplace listing describes as a user-owned memory shared between Claude and the user's other AI tools, bundles this connector along with skills and hooks.